`work.data.type` tells an orchestrator whether an item from the Claude Managed Agents self-hosted work poller is a session. Code that dispatches containers itself must skip any item whose type is not `"session"`. In Python, with an `AsyncAnthropic` client:

```python
async for work in client.beta.environments.work.poller(
    environment_id=environment_id,
    environment_key=environment_key,
    auto_stop=False,
):
    if work.data.type != "session":
        continue
    ...  # start a container for this session
```

A loop that hands each item directly to the SDK worker's `handle_item()` can omit the test, because that method performs it.